**A named workspace does not always mean one workspace**

Elena reviews a contractor's work on her startup's Anthropic organization. The record of the contractor's automated sign-in names the staging workspace, so she assumes production is out of its reach.

She needs to check a second field first. The record is a `platform_federation_rule_created` activity in the Claude API's compliance activities feed (`GET /v1/compliance/activities`), which logs a new OIDC federation rule letting an external identity provider's tokens authenticate. Its optional `workspace_id` is the tagged ID of the workspace the rule references, if one was set. It may appear alongside `applies_to_all_workspaces`, which takes precedence. Consider these two fields from an activity:

```json
{
  "applies_to_all_workspaces": true,
  "workspace_id": "wrkspc_01HX..."
}
```

This rule covers every workspace in the organization, production included, even though one workspace is named. Elena should read the `applies_to_all_workspaces` boolean before drawing any conclusion from `workspace_id`.